**What kinds of tools does the productivity plugin hook up to?**

There are six kinds. The productivity plugin in Anthropic's anthropics/knowledge-work-plugins repository groups its connectors into categories, and each category has a placeholder that the plugin's files use in place of a product name. Chat is written `~~chat`, email is `~~email`, and calendar is `~~calendar`. The knowledge base category appears as `~~knowledge base`, the project tracker category as `~~project tracker`, and the office suite category as `~~office suite`. Each placeholder stands for whatever tool the user connects in that category.